**Q: I assumed `ant profile set` was a general key-value store, so I was going to save a default model name and my API key on a profile. Does it take any key I like?**

No. In the `ant` CLI for the Claude API, `ant profile set` has six writable keys:

- `workspace_id`
- `base_url`
- `organization_id`
- `scope`
- `client_id`
- `console_url`

Neither a model name nor an API key is among them. Pass the model on the request with `--model`, as in `ant messages create --model claude-opus-5-6`, and supply an API key through the `ANTHROPIC_API_KEY` environment variable, which the CLI reads. For the keys that are writable, the command looks like this:

```bash
ant profile set workspace_id wrkspc_01... --profile other-ws
```